**Q: Slack plugin: how do I look up a channel or a person rather than a message?**

Two dedicated tools handle those lookups, according to the slack-search skill in the partner-built Slack plugin (GitHub repository anthropics/knowledge-work-plugins). The tool `slack_search_channels` finds Slack channels by name or by description, so a channel can be found from what it is described as covering, not only from its name. For people, `slack_search_users` matches on name, email or role. The skill lists both alongside the two message search tools, `slack_search_public` and `slack_search_public_and_private`.